**Q: I thought a custom output style just stacked on top of Claude Code's normal coding instructions. Doesn't it?**

Not by default. A custom Claude Code output style (a markdown file that sets Claude's role, tone, and format) leaves out the software engineering instructions of the `claude_code` preset and uses yours instead. To keep those instructions and layer your own on top, add this line to the style's frontmatter:

```markdown
keep-coding-instructions: true
```

There is a catch. The software engineering instructions exist only in Claude Code's full system prompt, so `keep-coding-instructions` has no effect in a session that runs on the shorter system prompt. Setting `CLAUDE_CODE_SIMPLE_SYSTEM_PROMPT` to `0` selects the full prompt on any model.